**Troubleshooting: an unfamiliar CA under Certificates on a Claude Enterprise MCP tunnel**

**Symptom.** An Owner has revoked a setup token under **Setup tokens** on the tunnel's page in claude.ai, yet **Certificates** still shows a certificate authority (CA) that nobody recognizes.

**Background.** A setup token lets its holder add CAs to the tunnel through the beta tunnel certificate API. Revoking the token leaves those CAs where they are, so a remaining entry is no fault in itself. This is the reason that the Owner compares the list with the installs' CA fingerprints once for every setup token.

**Check 1: was any install missed?** The fingerprint set has to cover all installs of the tunnel.

* Include stopped installs.
* Include each install on a shared cluster or host separately.
* With Helm, use that install's own name and cluster context.
* With Docker Compose, work from that install's own deployment directory.

Two things affect the count. An added host contributes no CA of its own, because it uses the CA of its first host. A forward proxy's CA isn't expected to appear either.

**Check 2: is it an old CA that is still in service?** If the entry remains unmatched, go through the procedure for revoking an unused certificate together with an Owner. Its first job is to exclude the possibility that an install is still serving an older CA.

**If no explanation turns up.** Carry out the response for a compromised MCP tunnel as well. The Owner having revoked the CA does not remove that requirement.